**Making the case for restructuring a veterinary clinic assistant**

The lead developer of a veterinary practice tool has one oversized prompt covering appointment triage, discharge notes and vaccine reminders. Her manager asks what the team would gain from breaking it into separate packages.

Agent Skills, modular packages of instructions, metadata and optional resources for Claude, offer three key benefits she can cite:

* **Specialization:** each Skill tailors Claude's capabilities for a domain-specific task, such as writing discharge notes in the clinic's style.
* **Less repetition:** a Skill is created once, and Claude then uses it automatically when it is relevant.
* **Composition:** Skills can be combined for complex, multistep tasks, such as triaging a visit, drafting the discharge note and preparing the reminder.

Her app runs on `claude-opus-4-8`, which is one of the models that support Agent Skills.